Developers who want Claude Code to have code intelligence for Java can connect it to a Java language server, a program that analyzes source code and supplies information such as errors and completions. On the Claude marketplace, the plugin that makes this connection uses the Eclipse JDT Language Server. Its name is Java LSP (Eclipse JDT.LS), and its marketplace slug is `jdtls-lsp`.